**Is a list of banned commands enough for a Claude bash tool handler?**

*I've run shell automation for years. My handler for the Claude API's `bash_20250124` tool refuses a set of dangerous commands and lets the rest through.*

A blocklist like that is not sufficient. The commands are untrusted model output, so reverse the logic: keep an allowlist, a fixed set of permitted executables, and refuse anything that is not on it.

The handler should also reject commands that contain shell operators: `&&`, `|`, `;`, backticks (`` ` ``) and `$()`. A Python check for them looks like this:

```python
OPERATORS = ["&&", "|", ";", "`", "$("]

def has_operator(command):
    return any(op in command for op in OPERATORS)
```

Combine these checks with an isolated environment, timeouts, resource limits and logging of every command.